Sharing a slide deck from within Claude, and controlling access afterward, is handled by a group of four tools in a presentation plugin. The sharing tools are `deck_share_presentation` and `deck_get_share_link`, and the permission tools are `deck_list_permissions` and `deck_revoke_permission`. They are part of Brightdeck, also called A.I. Slides by Brightdeck, which the Claude marketplace lists for creating PowerPoint-compatible presentations.